"I'm sorry, but I don't have access to up-to-date weather information" is the kind of reply Claude typically gives when a chat app asks it about the weather in San Francisco, California, and no tools have been supplied. Claude knows only what it was trained on, so live conditions are out of its reach by default. A developer who sees this response in an application built on Claude with Amazon Bedrock can solve it with tool use, the feature that links Claude to external data sources such as a weather API.